To keep the credential for your self-hosted Claude Managed Agents server from leaving for Anthropic, check the address in every cURL sample you copy. Samples are written against `https://api.anthropic.com`, so running one as written sends the credential there. After you point your client at your own server, substitute the environment variable `$ANTHROPIC_BASE_URL` for that address in the command.